**Five-hour reset (Claude limit reset type)**

The five-hour reset is one type of limit reset, an offer that eligible Claude plans occasionally receive to restore usage. Its target is the five-hour session limit. As soon as the user applies it, that session limit returns to full right away. The other two types of limit reset are the weekly reset and the Fable limit reset, and each restores usage in its own way.